**The complete resilient bot example in the Zoom plugin's Meeting SDK Bot (Linux) guide**

The Meeting SDK Bot (Linux) guide belongs to the partner-built Zoom plugin in the anthropics/knowledge-work-plugins repository. Its complete resilient bot example is a C++ `main()` with eight numbered steps:

1. Load the configuration.
2. Initialize the Meeting SDK.
3. Authenticate the SDK with a JWT.
4. Fetch meeting info and an OBF ("on behalf of") token from the REST API.
5. Join the meeting with retry.
6. Let SDK callbacks handle `StartRawRecording`, subscription and reconnection.
7. Keep running until the meeting ends.
8. Clean up.

```cpp
// 1. Load configuration
BotConfig config = loadConfig();
// ...
// 7. Keep running until meeting ends
bot.runEventLoop();
```